`Cross-matter context` is a setting in the practice-level CLAUDE.md file of Anthropic's litigation-legal plugin. It governs whether the `matter-workspace` skill, which keeps each client or engagement in its own workspace, may look at more than one matter. The skill states the rule this way: it "never reads across matters unless `Cross-matter context` is `on` in the practice-level CLAUDE.md."